For work on incidents and alerts from Claude, two groups of tools are named on a Claude marketplace page. The incident group contains `incident_create` and `incident_list`. The alert group is larger, with four entries: `alert_stats`, `alert_source_list`, `alert_show` and `alert_list`. Both groups belong to the incident.io connector, which lets users manage their incident.io workspace from one place.